**Q: What's the exact shape for web search limited to two sites, with a US location? Claude Managed Agents, raw JSON.**

The settings go on a `web_search` entry inside the `configs` array of the prebuilt toolset, `agent_toolset_20260401`:

```json
{
  "type": "agent_toolset_20260401",
  "default_config": { "permission_policy": { "type": "auto" } },
  "configs": [
    {
      "type": "web_search",
      "name": "web_search",
      "enabled": true,
      "allowed_domains": ["docs.example.com", "arxiv.org"],
      "user_location": { "type": "approximate", "country": "US", "timezone": "America/Los_Angeles" }
    }
  ]
}
```

Both `type` and `name` are `web_search` on this entry. `allowed_domains` lists the only hosts the tool can reach and cannot share an entry with `blocked_domains`. In `user_location`, `country` is a 2-letter uppercase ISO 3166-1 code and `timezone` is an IANA name. The allow-list here covers `web_search` alone, because `web_fetch` carries its own list.